**`app.callServerTool()` in the embedded-site sign-in flow**

`app.callServerTool()` lets an MCP App view in Claude fetch a sign-in token for a website it embeds. The server's tool returns a short-lived, single-use token and has `_meta.ui.visibility` set to `["app"]`, which doesn't guarantee secrecy. The view forwards the token to the frame with `postMessage`, using the site's exact origin as the target origin. The site verifies that `event.origin` is `https://` followed by the connector's sandbox host, the `claudemcpcontent.com` subdomain serving the view. It then sends the token to your server, which exchanges it for a session only if the request's `Origin` header is the site's own origin.